Someone holding a scrambled 3x3 puzzle cube can have Claude produce a turn-by-turn sheet for solving it. Each move on the sheet is a numbered picture marked with an arrow, and after every five turns there is a view of how the front has to look at that point. To get started, the person either sends photos of all six sides or types out the colors. The Claude marketplace lists this plugin under the name Cube Solver.